**How Claude fills the gap between pattern matching and human moderators**

Claude, used to moderate user-generated content, pairs semantic understanding (grasping what content means) with the ability to deliver decisions quickly. Each alternative is weak on one side. Traditional machine learning approaches, including bag-of-words models and simple pattern matching, often have difficulty capturing tone, intent and context. Human moderation excels at meaning but needs time for content to be reviewed. Needing both qualities is a key indicator for picking Claude.